**I'm new to batches on the Claude API. I called cancel, got a normal response back, and yet the canceled count is zero. Doesn't a successful cancel call mean something got canceled?**

Not necessarily. Canceling a Message Batch asks the system to stop, but it can end with no canceled requests at all. That happens when the batch's requests were non-interruptible: during the `canceling` state that follows your call, the system may run such in-progress requests to completion.

A successful response from `POST /v1/messages/batches/{message_batch_id}/cancel` is therefore no guarantee of how much work was stopped. Read the `canceled` number in the batch's `request_counts` for the actual total, and write your code so that zero is treated as a valid outcome.